The GitKraken MCP server powers the GitKraken plugin for Claude. Through it, the plugin gives Claude access to cross-platform Git data. The plugin's marketplace listing names three things this lets a user do without switching tools: query the status of a project, review its history, and track work items.